When a company has its own way of computing a metric, such as a customer health score or a normalized financial figure, it usually wants every analysis to use that one definition. Claude can apply it consistently if the logic exists in Databricks as a Unity Catalog function, meaning custom Python or SQL code that the organization created to calculate values, transform data or call external APIs. The connector that gives Claude the ability to execute these functions is the Databricks Functions Server.